**Q: How do I re-enable idle cleanup on Kubernetes after rolling back self-hosted Claude Managed Agents?**

Idle cleanup, which deletes `/workspace` files of long-idle sessions, is set by `dispatcher.retentionDays`. Keep it off on 0.17.x or earlier, and until your usual idle limit has passed since any database restore. Otherwise, copy the files that you want to keep, because sessions already past the limit can lose them within minutes.

In the running release's sandbox values files, set `dispatcher.retentionDays` to the values that you wrote down before changing them to `0`. Then apply them with the sandbox chart's `helm upgrade`, run from that release's archive:

```bash
helm upgrade cma kubernetes/chart --namespace cma -f cma-values.yaml --wait
```

Repeat it for each environment with its own Helm release name, namespace, and sandbox values file.